**Q: I assumed we had to appoint internal Claude Code champions before launch day. Is that the recommended order?**

No, recruitment comes afterward. The Claude Code communications kit recommends finding champions after launch by sending a direct message to the two or three people who are most active in your `#claude-code` channel.

The kit's draft DM opens by telling the person that their posts are doing more for adoption than the announcement did, then invites them to make the role semi-official. It describes the job as low lift: mostly keep posting what they already post. On top of that, it offers first crack at new features and a direct line to the Anthropic team, and the sender offers to share a short playbook if they agree. Replace placeholders such as [name] and [thread / screenshot] before sending.